**`traces.content_mode` in the Anthropic SDK**

`traces.content_mode` is the Anthropic SDK's OpenTelemetry option for including prompts and responses in spans. Its default is `metadata_only`. To record that content, set the option to `content` in code or use the environment variable:

```bash
ANTHROPIC_OPEN_TELEMETRY_TRACES_CONTENT_MODE=content
```

Names vary by language: `traces.contentMode` in TypeScript, Java and PHP, `Traces.ContentMode` in C#, `option.WithOpenTelemetryTracesContentMode()` in Go and `Traces::content_mode()` in Rust.